`status: "running"` has two uses in async tools on the Messages API, depending on which `tool_result` block carries it. On a call's first result, the one in the `user` message right after the call, it makes the call async. On a late result, meaning any later block for the same call, it produces a progress update. Either way the call remains open. The value applies to custom tools that the request defines, on Claude Opus 4.8 and newer models; older models return a 400 error for a request with a running result.